**Fast launch numbers are one thing, but did people stick with Windsurf, or just try it once and leave?**

Windsurf had the same worry. In Anthropic's case study, the company, whose AI coding platform uses Claude, said: "At first, we were afraid people would try this out as a novelty or demo, but after looking at the data, we are seeing very high retention numbers and users keep returning daily." Some users even dropped their existing IDEs (Integrated Development Environments) to switch to Windsurf full-time, which the company had not expected so soon. Anshul Ramachandran of Windsurf said, "We hoped to get there someday, but perhaps not on day two."